On a Claude Team or Enterprise plan, a person may find that their Cowork scheduled tasks stay on the computer and don't move to the cloud. The step to take is asking an admin to verify the settings, including for any custom role, which requires identical access. The admin should confirm that **Scheduled tasks** is enabled and that one of two other settings is on as well: **Cowork in the cloud** or **Chat and Cowork unified**.